**One member installed a plugin once, yet I see two `claude_plugin_downloaded` entries. Is the feed duplicating events?**

Two records are expected for a member's own first install. The optional `reason` field on `claude_plugin_downloaded`, returned by the Claude Compliance API at `GET /v1/compliance/activities`, explains why each one was recorded:

- `user_action`: the member explicitly installed, updated or downloaded the plugin.
- `first_delivery`: a fetch created the member's install record for the plugin. That is its first delivery to them, either a background sync of a plugin distributed to them or their own first install.
- `unspecified`: the third possible value.

A member's own first install is both an explicit action and a first delivery, so it carries a `user_action` record and a `first_delivery` record. The field can also be null or absent.